**`CLAUDE_CODE_MAX_SUBAGENT_SPAWN_DEPTH`: how the default changed**

`CLAUDE_CODE_MAX_SUBAGENT_SPAWN_DEPTH` is the Claude Code environment variable for the number of subagent layers allowed below the main conversation, and its default has had two values. In v2.1.217 through v2.1.218 the default was 1, so a subagent couldn't spawn its own subagents unless you raised the limit. Release v2.1.219 raised the default to 3, at which subagents can spawn their own and a third-layer subagent can't spawn further.